A team holding several Claude API keys might ask how its usage and bill divide among them. Beginning June 27, 2024, Anthropic's Developer Console could show that breakdown by API key, and it could also present usage and billing as token counts or as dollar amounts. Developers found these views in two tabs introduced that day, called Usage and Cost.